The fixed N-agent team example in the Claude Cookbook's async multi-agent orchestration recipe runs three agents: one lead and two helpers, each with a one-line persona. They share a system prompt template, written in Python as:

```python
TEAM_SYSTEM = "You are {name}, one of 3 agents working together (peers: {peers})."
```

The agents only introduce themselves to each other with the `send_message` tool. No domain tool is involved, so the example exercises the messaging path alone. The lead then writes a one-sentence summary and ends the run.